`"drop_block"`, a value of the beta Claude API setting `thinking.block_binding.prefix_mismatch_behavior`, makes the API discard thinking blocks invalidated when older computer use screenshots are pruned on a model with preserved thinking. It doesn't work when `thinking.type` is `"disabled"` or `"between_tools"`. An application that uses one of those types, on a model that accepts it, must do the removal itself: every `thinking` and `redacted_thinking` block after the earliest pruned screenshot has to be taken out.